**Where subagent history is kept (Claude Agent SDK)**

The Claude Agent SDK does not store a subagent's conversation record together with the main conversation. Transcripts of subagents, the separate agent instances that handle focused subtasks, go into separate files whose persistence does not depend on the main conversation. They are subject to a cleanup period, which is named `cleanupPeriodDays`.